**Giving an MCP receiver proof of the caller**

Consider an internal MCP server that should confirm whether a call comes from your billing agent or your support agent. If those agents run on a self-hosted Claude Managed Agents server, that server can include a signed credential with a short lifetime in their MCP calls, and the receiver checks it to establish the calling agent. These credentials are called agent tokens. They're optional and are listed as a capability of self-hosted servers only.